An existing Python call to Claude Opus 5.5 can produce its output at a higher rate after a one-line change. The model ID `claude-opus-5-5`, `max_tokens`, `messages` and the loop that prints text blocks all stay put. The added line, `speed="fast"`, requests fast mode at premium pricing. On Microsoft Foundry that argument is left out, and a `claude-opus-5-5-fast` deployment is used instead.

```python
import anthropic

response = anthropic.Anthropic().messages.create(
    model="claude-opus-5-5",
    max_tokens=4096,
    speed="fast",
    messages=[{"role": "user", "content": "Draft a user guide for a to-do list app"}],
)

for block in response.content:
    if block.type == "text":
        print(block.text)
```